If your Claude Code plugin keeps a `SKILL.md` in its top-level folder, validating the plugin directory won't catch mistakes in that file, because the check passes over it. A `CLAUDE.md` in the same top-level folder triggers a warning, although its text isn't read. Both behaviors apply to `claude plugin validate` when the path you give it is a plugin directory.